# Wiring listeners into email sync in the email-agent demo

The email-agent demo in the anthropics/claude-agent-sdk-demos repository has a listeners design written in TypeScript. A listener is a script file that exports a `config` object and a `handler` function, and it runs when an event such as an incoming email occurs. The class that joins listeners to the mail flow is `EmailSyncService`.

```typescript
import { ListenersManager } from "../ccsdk/listeners-manager";
import { EmailAPI } from "./email-api";

class EmailSyncService {
  private listenersManager: ListenersManager;
  private emailApi: EmailAPI;
  private clients: WebSocket[] = [];

  constructor() {
    this.emailApi = new EmailAPI();
    this.listenersManager = new ListenersManager(
      this.emailApi,
      (notification) => this.broadcastNotification(notification)
    );
  }

  async initialize() {
    await this.listenersManager.loadAllListeners();
  }

  async syncEmails() {
    const newEmails = await this.fetchNewEmails();
    for (const email of newEmails) {
      await this.storeEmail(email);
      await this.listenersManager.checkEvent("email_received", email);
    }
  }

  private broadcastNotification(notification: any) {
    for (const client of this.clients) {
      client.send(JSON.stringify(notification));
    }
  }
}
```

The constructor hands `ListenersManager` two things. One is a freshly created `EmailAPI` instance. The other is a notification callback, which forwards whatever a listener announces to `broadcastNotification`.

Loading is a separate step from construction. The listener files are read when `initialize()` awaits `loadAllListeners()`.

Each sync handles new emails one at a time and in a fixed order. An email is saved to the database through `storeEmail(email)` first, and only afterwards does `checkEvent("email_received", email)` give the matching listeners their turn. The listeners act through context methods, which are helpers such as `notify` and `starEmail` that the manager passes to each handler.

Delivery to the user interface is a plain broadcast. `broadcastNotification` walks through `this.clients`, serializes the notification with `JSON.stringify`, and sends it to every connected WebSocket client.